Steps two and three of MCP tunnel breach response on Claude Platform (research preview) are detaching and archiving, and both follow the shutdown of the tunnel stack. Detaching means taking the upstream MCP servers, the servers that the tunnel leads to, out of every Managed Agent session that uses them, and no longer passing their URLs in the `mcp_servers` block of Messages API requests. Archiving is done from the **MCP tunnels** list in the Claude Console or over the API. It invalidates the tunnel token and detaches the domain.